An IT reviewer is filling in an inventory of the add-ons that her company's event staff want to use with Claude. For each one she records how many tools it exposes and how their names are grouped.

The RainFocus connector's Claude marketplace listing shows 24 tools in two groups by prefix. There are 21 tools whose names begin with `get_`, such as `get_rooms` and `get_session_load`. Three begin with `post_`:

```
post_room_store
post_sessionTime_store
post_session_store
```

All three end in `_store`. She should copy the capital T in `post_sessionTime_store` exactly, since that name is otherwise easy to confuse with `post_session_store`. For her notes on permissions, the listing states that write actions are enabled individually by the RainFocus admin, tool by tool.